**Claude Desktop version and the programs on an SSH host**

The Claude Desktop version determines the version of both programs that the app puts on the host of an SSH remote session, namely the remote server and the Claude Code engine. This holds for Claude Desktop on third-party (3P) installed with the offline installer, whose package includes copies of the two programs for Linux hosts. Each Claude Desktop version therefore brings its own upload of both over the SSH connection.